In the webinar "Unified Claude: What it means for admins," Anthropic makes three claims about unified Claude, the single experience formed as Chat and Cowork come together. It says that one unified Claude is simpler for teams, that it makes using Claude for work easier for end users, and that admins will find it easier to govern.